**How do I find Claude API user profiles that were already restricted or banned before my webhook was set up?**

List them yourself. With organization webhooks (beta), you get no `user_profile.enforcement_action_opened` event for an action that opened before you registered your endpoint, or before Anthropic turned on event delivery for your organization. (Delivery of user profile events isn't live.) The action still appears on the profile.

List your profiles with both filter values:

```
enforcement_status[]=restricted
enforcement_status[]=banned
```

Keep requesting pages until `next_page` is `null`. A response might hold fewer profiles than `limit`, or none, before the list ends.

The filter returns a `400` if your `anthropic-beta` header has `user-profiles-2026-09-04` or an earlier user profiles beta.